# Glossary of terms around Claude search results

**`search_result` block.** A content block that hands Claude a piece of your own text so that it can be attributed. It carries a `source` (a URL or identifier), a `title` and a `content` array that holds text blocks only.

**Tool result.** The content an application returns after one of its custom tools has run. In Managed Agents, tool results are the only place where `search_result` blocks are accepted.

**`user.custom_tool_result`.** A Managed Agents event that is one example of such a tool result. Every search result placed in it must include the `citations` field, and `enabled` should be `true`:

```json
{
  "type": "search_result",
  "source": "https://docs.company.com/returns",
  "title": "Returns Policy",
  "content": [{ "type": "text", "text": "Items can be returned within 30 days." }],
  "citations": { "enabled": true }
}
```

**`agent.message`.** A Managed Agents event that comes back from the agent. It holds no citations, and sending blocks like the one above with `citations.enabled` set to `true` does not change that. Code that reads these events should not look for references to its search results in them.

**Zero data retention.** A data handling category for which search results are Eligible. The eligibility is qualified: restrictions apply to Covered Models. The applicable endpoint is `/v1/messages` with a `search_results` source.

**HIPAA.** The second data handling category listed for the feature. Its status is also Eligible, for the same endpoint, `/v1/messages` with a `search_results` source.

Note the two spellings: the content block type is the singular `search_result`, while the endpoint description for both data handling statuses uses the plural `search_results`.